`tag_key_not_list` is an error code that the List Project Tag Values endpoint of the Claude Admin API returns with HTTP status `400`. It appears when the project tag key being queried has `allow_any_value` set to `true`. The error is returned even if the key still has a list from before it was switched to allow any value, so that leftover list cannot be read through this endpoint. The Admin API for project tags is in beta for eligible Claude Enterprise organizations.